"Earlier models don't change," Anthropic wrote in its changelog on Dec 21, 2026, when it announced that summaries of Claude's thinking would no longer be streamed. An app that calls an earlier Claude model is therefore unaffected by the announcement. The end of streamed thinking summaries applies to Claude Opus 5.6 and Claude Sonnet 5.6.